**What do I install to get Claude API help inside Claude Code?**

*I'm new to this. A coworker mentioned a "claude-api skill" and I can't figure out where to download it for Claude Code.*

Nothing needs downloading. The `claude-api` skill, which gives Claude current reference material for the Claude API and its SDKs, ships with Claude Code. It switches on by itself in cases like these: you ask Claude to help build something with the Claude API, or your project already imports an Anthropic SDK (`anthropic` in Python, `@anthropic-ai/sdk` in TypeScript/JavaScript).

To call it up explicitly, type this in Claude Code:

```text
/claude-api
```